**Q: I assumed I had to install my plugin, or at least copy it into a special folder, just to try it in Claude Code. Is there a quicker way?**

Neither step is needed. Start Claude Code with the `--plugin-dir` flag and the path to your plugin:

```bash
claude --plugin-dir ./my-first-plugin
```

This loads the plugin for that one session without installing it. Since you supply the path at startup, the plugin directory can live anywhere, such as under `~/projects`. Once the session is up, run one of its skills, for example `/my-first-plugin:hello`.

The plugin loads only in sessions you start with the flag, so launching Claude Code without `--plugin-dir` won't include it.